A print shop is replacing the machine where it originally set up its Claude connection. A newer machine, which got its certificate files copied from the original, will stay on.

This is the only case where removing a Claude Enterprise MCP tunnel install requires moving the certificate authority (CA): the first Docker Compose host leaves, and added hosts that use its certificate remain. One added host becomes the new first host:

1. Copy everything in `data/` except `connect-token` from the first host, with the same owner and mode.
2. Delete any transfer copy, but keep your backup of `data/`.
3. Move the daily renewal to that host.
4. Create both containers again there.

Before deleting `data/` on the departing host, check that the CA is on the new first host. If the shop were retiring the added host instead, it would skip this step.